**Claude Docs**

Claude Docs creates documents that you write together with Claude and your team in real time. You can ask for a doc in the unified Claude experience, where chat and Claude Cowork share one conversation. Once it exists, you can edit it directly or tell Claude what to change, then share it by link or export it. Unified Claude is available on Pro, Max, and Ultra plans, and on Team and Enterprise plans with **Chat and Cowork unified** turned on.